A Claude Managed Agents (beta) session is a stateful resource, and its transcript persists until you delete it. Multiagent orchestration, which coordinates several agents within one session, is not eligible for zero data retention (ZDR). One exception exists: self-hosted Managed Agents under Legacy ZDR. The endpoints that this data handling applies to are `/v1/agents`, `/v1/sessions` and `/v1/environments`.